`/external_plugins` is a folder in the anthropics/claude-plugins-official repository with two kinds of contents. The first is third-party plugins that were added before plugin submissions moved to claude.ai/directory/manage. The second is Anthropic's channel plugins, of which the README names four: Discord, fakechat, iMessage and Telegram.